The Zoom Meeting SDK React Native package, `@zoom/meetingsdk-react-native`, is a wrapper around Zoom's native Meeting SDKs. That description comes from the React Native architecture notes in the partner-built Zoom plugin, a Claude plugin for planning, building and debugging Zoom integrations that is kept in the anthropics/knowledge-work-plugins repository on GitHub. The native SDKs being wrapped are MobileRTC on iOS and ZoomSDK on Android, and the package's JavaScript API sits in a layer above them.